**Optional headers when archiving a service account**

A request that archives a service account in the Claude API may carry two optional headers alongside its `org:admin` OAuth access token. One holds a single string, such as `2026-10-21`, and is named `anthropic-version`. The other holds an array of AnthropicBeta values and is named `anthropic-beta`. Both apply to the beta Archive Service Account endpoint, `POST /v1/organizations/service_accounts/{service_account_id}/archive`, and neither one is marked as required.